Out of habit, Marek adds `--init` to any `docker run` command whose container launches child processes, because he has been bitten by leftover processes before. He is about to test several MCP servers started through `npx` and reaches for the flag again.

With the MCP Inspector image, he can leave it off. A stdio server is a process that the Inspector spawns, and stdio servers launched with `npx` leave processes behind. The image's entrypoint is `tini`, which reaps those processes and forwards signals, so `docker run --init` is unnecessary:

```bash
docker run --rm -p 127.0.0.1:6274:6274 ghcr.io/modelcontextprotocol/inspector
```

There is one exception. If Marek overrides the image's entrypoint, `tini` no longer starts the container, and in that case he should add `--init`.